**Q: Which grades are most likely to get a reading problem misdiagnosed, per Anthropic's ELA differentiation guidance?**

Grades 3–5. The ELA reference of Anthropic's `k12-lesson-differentiation` skill calls this the highest-risk grade band for misidentification. Its reason is that a student who appears to have a comprehension problem may actually have a fluency gap. The warning belongs to rule R3.5, the K–5 check that has Claude determine whether a below-level student's likely barrier is decoding/fluency or comprehension/vocabulary before it selects scaffolds. For grades 3–5 the reference's default profile is a student with adequate decoding accuracy and low automaticity, whose comprehension degrades because working memory is taxed.